**Q: With Datadog's Temper, I take it the agent writes the app code and Temper then checks that code before deploying?**

Not quite. In Datadog's Temper, agents produce specifications instead of application code. The kernel reads each specification, verifies it through four layers of analysis, and deploys the running system that the specification describes. The specification is thus both the artifact that gets proved and the artifact that gets executed, and for that reason the July 2026 claude.com article on Temper says there is no drift between what was verified and what is running. The article contrasts this with simply wrapping an agent around a traditional codebase, which treats the matter as a throughput problem without closing the verification gap.